**I assumed the clock in Anthropic's time-awareness tests started at zero when the task was submitted. Right?**

Not in the measured runs. Those Claude Opus 5.5 runs, from September 24, 2026, used the "Time matters here" sentence and a whole-seconds stamp such as `[elapsed 252s]`, but the count began at the first token of the first response rather than at the start of the task.

A second detail matters if you're matching the team setup, where a lead agent can start helper agents. When a helper reported back, its report reached the lead in a separate message that came after the clock. It was not placed inside the last tool result, which is where the stamp goes when a message carries tool results.